To cut noise, a developer writing a keyword scanner for Claude Tag conversations strips everything between `<system-note>` tags, assuming Anthropic wrote it. The scanner also raises a "content removed" alert whenever it sees `<system-note></system-note>`.

Both shortcuts misread remote session transcripts from the Compliance API (Claude Enterprise only). Anthropic does add such tags around text meant for Claude, and the transcript can omit some or all of that text. No field marks the omission, and the tags remain, which is how an empty pair can appear. However, a person can type the same tags into a message. The tags alone therefore don't establish who wrote the enclosed text, and an empty pair doesn't establish that anything was left out.

The fix is to include the text between the tags in every scan or review and to treat an empty pair as inconclusive.